Looking up existing collections and the current user on Unsplash is handled in Claude by six tools whose names start with `get_`. Judged by name, `get_collection` fetches one collection and `get_assets_from_collection` fetches its assets. Sets of collections come from `get_featured_collections`, `get_related_collections` and `get_user_collections`, and the current user comes from `get_current_user`. Each is part of the Unsplash plugin, the Claude marketplace listing for free HD images.